**The system prompt as a fallback for progress updates**

The system prompt is the place to ask Claude for regular updates where turn-scoped system messages aren't available. A turn-scoped system message is an instruction lasting until the next user message, and the Claude API's beta quiet-agent pattern sends one after several silent tool-calling steps. Without that option, a request for regular updates in the system prompt serves the same purpose of keeping users informed during long agent turns.